A homework helper runs on Claude Haiku 4.5 for quick questions and on Claude Opus 4.5 for long problems, both with a calculator tool. Its developer expects reasoning after each calculation but only sees it at the start of the turn.

These two models have a special condition. Interleaved thinking, Claude's thinking between tool calls, is normally part of adaptive thinking. Claude Opus 4.5 (`claude-opus-4-5-20251101`) and Claude Haiku 4.5 (`claude-haiku-4-5-20251001`) interleave only with extended thinking, which is deprecated, together with the beta. The beta header is `interleaved-thinking-2025-05-14`. The developer needs both pieces on these models. The condition holds on the Claude API, Amazon Bedrock (including bedrock-runtime), Claude Platform on AWS, Claude Models on Google Cloud (Anthropic managed and Google managed), and Microsoft Foundry.